The UI APIs of the Zoom Apps SDK (`@zoom/appssdk`) consist of three methods, each taking an options object. `expandApp` accepts an `action` that is either `'expand'` or `'collapse'`. `openUrl` accepts a `url`. `showNotification` accepts a `title`, a `message` and a `type`, with `'info'` as an example of the type.

```javascript
await zoomSdk.expandApp({ action: 'expand' }); // or 'collapse'
await zoomSdk.openUrl({ url: 'https://example.com' });
await zoomSdk.showNotification({ title: 'Alert', message: 'Something happened!', type: 'info' });
```